# Worked example: an exempt coordinator in Washington

Suppose an HR business partner runs `/termination-review`, a skill in the employment-legal plugin of anthropics/claude-for-legal, on a salaried "Operations Coordinator" in Washington who receives no overtime. The skill's exempt misclassification flag fires only when three conditions all hold.

1. **State.** The employee must work in a state with a high exempt salary threshold: CA, NY, WA, CO, AK, or another state that the configuration's `## Wage & hour` section lists as high-threshold. Washington (WA) qualifies.
2. **Classification.** The employee must be classified exempt, meaning salaried with no overtime. This one is.
3. **Title.** It must contain "supervisor," "lead," "coordinator," "analyst," "administrator" or "specialist" in any letter case, or be an equivalent-scope title that the practice profile flags as risky. "Coordinator" matches.

All three are met, so the skill has Claude emit a warning that begins with this template:

> 🔴 **Potential exempt misclassification** — [title] earning $[X] in [state]. The exempt salary threshold in [state] is approximately $[Y] `[model knowledge — verify]`.

The warning sends the matter to `/employment-legal:wage-hour-qa` for the duties-and-salary classification check before termination. It explains why: a misclassified employee who is terminated has a ready-made FLSA (Fair Labor Standards Act) and state-wage claim with liquidated damages and attorneys' fees, plus PAGA exposure in California, and the separation agreement may not be able to release it cleanly. The skill calls a terminated plaintiff with unpaid-overtime exposure the most litigated wage-and-hour fact pattern in these states.

If the partner objects that the role "looks managerial," Claude is told to keep the flag, because the premise of a misclassification claim is that titles lie. If the partner asks for a back-pay estimate, the skill does not compute one and routes the request to `wage-hour-qa` Step 2a.